**From planning to benchmarking in six stages**

Learners begin by planning ("Lay the groundwork") and then supply background ("Give AI the context and goals it needs"). Seven habits usable with any AI tool come next, under "Build good habits for working with AI." Delegation follows in "Learn to work agentically," then exploration in "Find the edge of Claude's evolving capabilities," and finally measurement in "Set benchmarks for the progress that matters to you." These six stages form Claude Academy's AI Fluency for Scientists (beta).